Tomás leads a team of four backend developers who now write much of their code with an AI assistant. He worries that flaws will slip in while code is being generated and surface only long after review. He wants security checks to happen inside that same workflow.

The Snyk Security plugin in the Claude marketplace addresses this. Its listing describes Snyk MCP, which it says enables AI assistants to perform security scanning on four targets: code, dependencies, infrastructure and containers. The stated aim is to integrate Snyk's security capabilities directly into AI-assisted development so that vulnerabilities are proactively identified and fixed "during code generation and review."

For Tomás, the timing is what matters. According to the listing, the scanning belongs at the two moments he is concerned about, when the assistant produces code and when someone reviews it. He can install it with the "Add to Claude" button on the plugin's page.